**I assumed async on the Claude API was all-or-nothing per turn. If Claude requests two tools together, must both run in the background?**

No. With parallel tool use, where Claude calls several tools in one response, some of those calls can be async while others get their final result immediately. Answer both in the same message:

```json
[
  {"type": "tool_result", "tool_use_id": "toolu_01", "content": "Export started and still running.", "status": "running"},
  {"type": "tool_result", "tool_use_id": "toolu_02", "content": "Account is active."}
]
```

The first call accepts a late result, sent when the work finishes. The second has no `status`, so it's final.

You need a model that supports async tools and the wait tool (`wait_20261101`) in `tools`. Only calls to custom tools that the request defines qualify; server tools, MCP connector tools, and Anthropic-schema client tools such as bash don't.